**Zero data retention and Claude Managed Agents**

Zero data retention (ZDR) does not cover Claude Managed Agents (beta): the feature is not eligible. There is one exception, which is self-hosted Managed Agents under Legacy ZDR. Sessions in Managed Agents are stateful resources, and their transcripts persist until you delete them.